For two seasons, a vineyard's tasting-note generator has run in the same Claude Platform workspace. Its developer has just made a key in Azure and expects that attaching it to this workspace will bring everything already stored there under the vineyard's key.

That won't happen. When a customer-managed encryption key (CMEK) from Azure Key Vault is set up, a workspace's existing data stays under Anthropic's key. For this reason the workspace that uses the key is ideally a new one. A new workspace is a recommendation, but a second condition is firm: the workspace has to be one that retains data.

The developer's better plan is to have a fresh, data-retaining workspace ready before starting the setup, use the Azure key with it, and run the generator there. The person doing the setup on Claude Platform has to be an Organization Admin.